**Q: Security review question. Under what conditions could a script in Claude Managed Agents forge the result of a custom approval tool?**

**A:** With async tools in Managed Agents (beta, header `managed-agents-2026-04-01`), the agent calls tools from scripts, and a script can send a custom tool's result itself. In any environment, it needs a call that can use a credential that the API accepts for `user.custom_tool_result`. A self-hosted sandbox adds a second case: any code that can use the worker's credential can do the same. For these reasons, don't treat a custom tool's result as proof of approval. Fill your approval records from the approver, and check them in the code that performs the risky step.